**Getting a checkmark in front of each bullet on a slide**

A list whose items begin with checkmarks relies on character `&#252;`, the checkmark in Wingdings. In the PowerPoint XML patterns of the Pitch Agent plugin's pitch-deck skill, found in anthropics/financial-services, every paragraph of the list repeats the same paragraph properties, with `marL="342900"` and `indent="-342900"`:

```xml
<a:pPr marL="342900" indent="-342900">
  <a:buFont typeface="Wingdings" panose="05000000000000000000" pitchFamily="2" charset="2"/>
  <a:buChar char="&#252;"/>
</a:pPr>
```

The typeface is declared by `<a:buFont>`, and the bullet character itself is declared by `<a:buChar>`.